**The script exits cleanly and still gets an error**

Rafael's script tells Claude Code to block certain commands and explains why. He builds the reply by gluing strings together in Bash. It works until a command contains quotation marks, and then an error notice appears although the script exits 0.

The script is a Claude Code hook, and the notice tells him which problem he has. A JSON validation message means the hook's stdout parsed as JSON but failed schema validation. A JSON parse message means the stdout looked like a JSON object but wasn't valid JSON. Both happen even on exit 0.

Rafael's notice shows a parse message, which matches the unescaped quotation marks in his output. The fix is to build the payload with a JSON encoder such as `jq` instead of string concatenation, so quotes and backslashes inside values are escaped.